Copying a colleague's Python login code into a note-taking tool, a developer gets stuck on two lines that read a token file she doesn't have. Her app is registered as a public client for signing in with Claude (beta), and the code sends login values to `auth.claude.com` ahead of the redirect as a pushed authorization request (PAR).

The missing token is a client assertion, a short-lived JWT from an identity provider. A public client has none, so it omits `client_assertion_type` and `client_assertion`, along with the function that reads the file. The other fields remain:

```python
response = httpx.post(
    "https://auth.claude.com/v1/oauth/par",
    json={
        "response_type": "code",
        "client_id": CLIENT_ID,
        "redirect_uri": REDIRECT_URI,
        "scope": "openid email",
        "state": state,
        "nonce": nonce,
        "code_challenge": code_challenge,
        "code_challenge_method": "S256",
    },
)
```

The reply still supplies the short-lived `request_uri` that the browser carries with the client ID.